**Finding out why a workspace role update failed**

A failed call to the Claude API's beta Update Workspace Member endpoint can be of two kinds. It may be one of the general HTTP errors possible on every method, or it may carry a code listed for this endpoint, such as `sandbox_egress_restricted`. To read such a code, open the response body and follow `error`, then `details`, then `error_code`. Written as a path, the field is `error.details.error_code`.